Rotating a webhook endpoint's signing secret on Claude's API platform makes the old secret invalid right away. To see which endpoints had their secret rotated, query the Compliance API activity feed and read `webhook_endpoint_id` on each result. Rotations are recorded under the type `platform_webhook_endpoint_secret_updated`, which the `activity_types[]` parameter can select:

```
GET /v1/compliance/activities?activity_types[]=platform_webhook_endpoint_secret_updated
```